**The Trending tag**

Trending is a tag in the Claude directory developer portal's beta metrics that marks servers in the top 10 by recent growth. Growth is measured in the same message-based count that determines Directory rank: distinct Claude accounts that sent the server any MCP message in the last 30 days, including protocol messages such as `initialize` and `tools/list`.